**I'm new to this. If I add the Migma email plugin to Claude, do I have to explain my brand's look and voice from scratch every time I want an email?**

No. Migma, the email marketing plugin on the Claude marketplace, starts by reading your company's website and building what it calls your "Brand DNA." That profile covers your logo, colors, fonts and tone of voice. You can also save lasting facts about the business, such as your products, offers and policies. Each new email then starts from that stored knowledge, so the same background does not need to be restated for every campaign.